The `workspace_role` of a service account governs two things in a Claude API workspace. First, it determines what the service account can do in that workspace. Second, it determines which workspace-scoped permissions the service account can be granted when it authenticates through federation. The role is set in the body of the beta endpoint `POST /v1/organizations/workspaces/{workspace_id}/service_accounts`, which adds the service account to the workspace.